**One limit for what is stored, another for what is returned**

An agent that appends to `/memories/notes.txt` over many sessions raises two separate questions: how large may the file become, and how much of it should come back in a single read? For the first, the application monitors file sizes and enforces a maximum. For the second, an optional measure is to limit the characters in each `view` result and have Claude fetch the rest in pages through `view_range`. Both controls live in the handler that your application provides for the Claude API's memory tool.